**Two debugging lookups in Claude Tag: applied settings and Activity Feed events**

Reading what applies in a channel and reviewing the Claude Tag Activity Feed events are two separate checks for debugging a Claude Tag configuration. The channel read lists each setting together with where that setting comes from. The Activity Feed events cover changes, showing which settings a change touched. Both checks are debugging aids for work with the Claude Tag API, which is in beta and limited to Claude Enterprise organizations.